Owen runs a small print shop and fears that the wording of his requirements for a prepress technician is scaring off people who could do the job. Several lines in his draft begin with "expertise in." The job-post-builder skill in Anthropic's Small Business plugin covers this choice of words in its Job Post Structure Guide, the reference file Claude is told to use for every job post. Under the Required list of the What We're Looking For section, the guide advises writing "experience with" instead of "expertise in" where possible. Its reason is that the phrase is "less intimidating and still accurate." Owen's line "expertise in color correction" would become "experience with color correction." The advice carries the condition "where possible," so it is not an absolute ban on the stronger phrase.